**We'd like to advertise Enterprise Frontier Safeguards as a feature of our SaaS product. Do we just sign up?**

There are two approvals to clear. First, Enterprise Frontier Safeguards (EFS) is a beta feature that only eligible organizations can get, so if Anthropic hasn't approved yours, you need to apply. Second, EFS is meant for your organization's internal use only. Offering it to your customers requires Anthropic to approve your company for that.

EFS is available under your agreement with Anthropic, such as the Internal use only terms, the Commercial Terms of Service and the Service Specific Terms. These conditions apply when you set it up on Claude Models on Google Cloud (Anthropic managed).